**Why does outreach-composer care so much about matching my voice? Surely a well-structured email is what gets results.**

The outreach-composer skill, part of Anthropic's Small Business plugin, takes the opposite view. According to the skill, the single most repeated condition that small business owners set for outreach copy is some version of "without sounding like a bot." Its reasoning is practical: owners will not send copy that embarrasses them. A message that reads as generated is therefore worth nothing, however well it is structured. For that reason the skill treats voice fidelity, meaning how closely the copy matches the way the owner really writes, as the product itself and not as a finishing touch added at the end.